Working on a knowledge base for ElevenAgents voice and chat agents from a Claude conversation draws on six listed tools. Folders, text and URLs each have a create tool: `agents_create_kb_folder`, `agents_create_kb_text` and `agents_create_kb_url`. Document deletion has `agents_delete_kb_document`, and bulk operations have `agents_bulk_move_knowledge_base` and `agents_bulk_delete_knowledge_base`. The Claude marketplace shows all six under the ElevenLabs plugin.